**Does `RefusalFallbackMiddleware` wrap each Claude call, or is it configured once somewhere? PHP SDK.**

Configure it on the client. The middleware is the PHP SDK's client-side refusal fallback, meant for providers without server-side support, and it goes into the client's `requestOptions` under the `'middleware'` key:

```php
requestOptions: ['middleware' => [
    new RefusalFallbackMiddleware([['model' => 'claude-opus-4-8']]),
]]
```

From then on, the SDK retries refused `->beta->messages` calls, so send the requests you want covered through the beta messages interface. Use your provider's ID for the fallback model, and pass one `new BetaFallbackState()` per conversation as `requestOptions: ['fallbackState' => $state]`. Two clients are exceptions: on `MantleClient` (Amazon Bedrock) and `Foundry\Client` (Microsoft Foundry), the retry has to be written by hand.